**Q: We already number our tool calls 1, 2, 3 and so on. Can that counter serve as the `commandId` for a per-command network list in srt?**

It must not. The proxy in Anthropic Sandbox Runtime (srt) learns which invocation a connection belongs to from the proxy username, and the client inside the sandbox is the one presenting that username. The `commandId` is therefore the only thing binding a connection to a per-command allow list, so it must be unguessable. It needs at least 128 bits of randomness, and it must never be a counter, a timestamp or anything derived from the command. This produces a suitable 22-character id:

```typescript
import { randomBytes } from 'node:crypto'

const commandId = randomBytes(16).toString('base64url')
```